February 17, 2027 is the earliest retirement date for one of Anthropic's legacy Sonnet models, which gives teams that depend on it a date to plan a migration around. The commitment reads "not sooner than February 17, 2027", so it sets a lower bound. The model it covers came out on February 17, 2026, and is Claude Sonnet 4.6.